`with MyBrowser(backend, url_policy=url_policy) as browser:` manages the driver's lifetime in Anthropic's Python example of a browser toolset loop that skips the tool runner. `MyBrowser` is an example driver subclass, `backend` is your own browser automation wrapper, and `url_policy` is the check applied to `navigate`. All requests to Claude sit inside the block. The TypeScript example constructs the driver with `new MyBrowser(backend, { urlPolicy })` and awaits `browser.close()` in `finally`. The toolset is in beta in both SDKs.

```python
with MyBrowser(backend, url_policy=url_policy) as browser:
    messages = [{"role": "user", "content": "Open example.com"}]
    # the loop of requests and tool results runs here
```